**Worked example: reading a tool evaluation report**

The Python notebook "Tool evaluation" in the Claude Cookbook (September 10, 2025) prints a report after testing a calculator tool. Its sample run loaded eight numeric tasks from `evaluation.xml`, on pH, photon energy, mortgage payment, compound interest, a quadratic root, projectile distance, population standard deviation and sphere surface area. Most of those prompts fix the answer format, such as rounding to 2 decimal places.

The header of the sample report carried four lines:

- Accuracy: 7/8 (87.5%)
- Average Task Duration: 22.73s
- Average Tool Calls per Task: 7.75
- Total Tool Calls: 62

They come from this code in `run_evaluation`, where `results` holds one dictionary per task:

```python
correct = sum(r["score"] for r in results)
accuracy = (correct / len(results)) * 100
average_duration_s = sum(r["total_duration"] for r in results) / len(results)
average_tool_calls = sum(r["num_tool_calls"] for r in results) / len(results)
total_tool_calls = sum(r["num_tool_calls"] for r in results)
```

Seven scores of 1 over eight results give 87.5%. The 62 tool calls spread over eight tasks give 7.75 per task.

Below the header, `TASK_TEMPLATE` renders a block for every task. A block lists the prompt, the ground truth response (the expected answer), the actual response, ✅ or ❌, the duration, the tool call metrics as JSON, and the agent's summary and its feedback on the tools. Where a summary or feedback is absent, "N/A" takes its place.

In the sample, the compound interest block showed ground truth `11614.72`, actual response `$11,614.72`, a ❌, 18.64s and six `calculator` calls. A score requires the two strings to be equal.